**Getting educational insights between tasks**

A developer who wants Claude Code to teach along the way can have it insert educational insights between tasks. There is nothing custom to write, since a built-in output style, meaning a stored set of instructions for Claude's role, tone, and format, already does this. Its name is Explanatory, and you select it through the `outputStyle` key in `settings.json`:

```json
{"outputStyle": "Explanatory"}
```